A session in a Claude Code self-hosted environment (Team and Enterprise public beta) is offered again under a fresh order ID when no runner registers before the server-side lease runs out. That lease is 120 seconds by default and travels with each poll from the orchestrator, the process that spawns on-demand runners. Size it to your p99 delay between spawn request and runner registration, counting time spent waiting for platform capacity. The flag is `--expected-spawn-seconds`. The server accepts only 10 through 3600, and every orchestrator replica needs the identical number.

```bash
claude self-hosted-runner orchestrator --hooks-dir ./hooks --expected-spawn-seconds 600
```